`sessions.create()` in Claude Managed Agents (beta) starts a session that references an existing agent, the persisted config object. It is the wrong place for top-level `model`, `system` or `tools` fields, since all three are fields of `agents.create()`. When one particular session needs different values for them, Managed Agents has a separate mechanism for overriding the agent configuration for a session, and that mechanism is the route to take.